The `X-Zoom-App-Context` header, which Zoom sends in encrypted form when it loads a Zoom App's frontend, yields these fields once decrypted, according to the partner-built Zoom plugin in Anthropic's knowledge-work-plugins repository:

- `uid` is the Zoom user ID.
- `mid` is the meeting ID, included only if the user is in a meeting.
- `aud` is the app's client ID.
- `iss` is the issuer, `marketplace.zoom.us`.
- `ts` is a timestamp.